**Claude Code in Claude Desktop**

Claude Desktop includes Claude Code, the coding agent that reads a repo, edits files and runs commands, as a built-in part of the app. Getting started takes three steps: download Claude Desktop, sign in with your plan, and open the "Code" tab. No additional installation follows. This is the easiest way to get Claude Code, which is included with paid Claude plans.